Her books are reconciled, and the owner of a small web design studio asks what she will actually receive to hand to her accountant. Step 2 of the `tax-prep` skill in Anthropic's small-business plugin runs the `tax-season-organizer` skill in the chosen mode, using only the reconciled figures from Step 1, the book-closing step.

On the quarterly path, the input is closed-books YTD (year-to-date) net income, and the output is an estimated-payment breakdown with its due date and a full assumptions table. On the 1099 path, the input is reconciled payee-level payment detail, and the output is a 1099-NEC candidate list with W-9 status plus a missing-W-9 action list. In `both` mode she gets both sets. The math is US federal, the materials are for her accountant's review, and nothing is filed.